What someone does now, their past experience, their education and the skills they have are the details one Claude Agent SDK example collects about a person through web research. It then goes on to produce a 1-page `.docx` resume. The example that collects current role, past experience, education and skills is the Resume Generator demo in anthropics/claude-agent-sdk-demos.